**Cheat sheet for the view controls in `ant beta:sessions connect`?**

These keys change what the `ant` CLI's terminal view of a Managed Agents session displays:

| Key | Effect |
|---|---|
| Ctrl+O | Toggles detail: tool inputs and results, token usage, status events |
| PgUp / PgDn | Scrolls the transcript |
| End | Resumes following the session live |

Scrolling up pauses live following, so after looking back through the transcript, press End to pick up the live output again. To have the detail showing from the first moment without pressing Ctrl+O, launch the command with `--verbose` or its short form `-v`:

```sh
ant beta:sessions connect sesn_011CZkZAtmR3yMPDzynEDxu7 -v
```